Customers at a car-rental kiosk tap their fingers while the assistant composes an answer about fuel policy. The kiosk recently moved to Claude Sonnet 5.6, and a teammate proposes opening the prompt with an instruction to stop deliberating.

That option exists, but it comes second. When Claude Sonnet 5.6 responds too slowly, the first thing to try is `low` effort, the request setting under which the model thinks less and can skip thinking on simpler requests, though it checks its work less. In a Python Messages API call it looks like this:

```python
output_config={"effort": "low"}
```

If responses are still too slow at `low`, the next step is prompting Claude Sonnet 5.6 to think less. This can lower quality, especially on tasks that need reasoning, such as working out a late-return charge across several days. Turning thinking off isn't available on this model: such a request returns a 400 error.